**All local checks pass. Is the issuer active on the tunnel?**

You can't tell yet. OpenSSL checks on `ca.crt`, `tls.crt` and `tls.key` look only at files on your machine, so the certificate authority (CA) could be missing from the Claude Enterprise MCP tunnel, revoked or expired. A missing CA has to be added, while a revoked or expired one has to be replaced. To learn which applies, give an Owner the SHA-256 fingerprint of `ca.crt` to find on the tunnel's page under **Certificates**. Only a CA added earlier in the same task is exempt.